**Self-hosted runner, `managed-mcp.json` on the host. Does `claude-code-remote` get blocked?**

On a self-hosted runner with Claude Code v2.1.301 or later, no. The `claude-code-remote` server still loads while `managed-mcp.json` is deployed, but with only its repository tools.

`managed-mcp.json` is the file an administrator deploys to take exclusive control of which MCP (Model Context Protocol) servers Claude Code loads, and `claude-code-remote` is one of the exceptions to that control. Both conditions matter: the session runs on a self-hosted runner, and the version is v2.1.301 or later. If you're relying on those repository tools, check the Claude Code version on the runner.